The session's permission policy limits what a custom self-hosted worker for Claude Managed Agents (beta) executes. Such a worker, which you build by calling the Environments Work endpoints directly, runs only the tool calls that this policy allows. After a call runs, the worker returns the outcome as an event, either `user.tool_result` or `user.custom_tool_result`.